An IT administrator, Farid, is rolling out a deletion guard for Claude Code to Windows developers. Group Policy on some of their machines stops PowerShell scripts, and he wants a risky command refused whenever the guard itself cannot start.

The guard is a Claude Code `PreToolUse` hook, run before each matching tool call. Its `-ExecutionPolicy Bypass` flag lets the local script run only where Group Policy doesn't block it. To deny the call when the script can't run, Farid sets `onFailure` to `"block"` on the hook handler:

```json
{
  "type": "command",
  "if": "Bash(rm *)",
  "command": "powershell.exe",
  "args": ["-NoProfile", "-ExecutionPolicy", "Bypass", "-File", "${CLAUDE_PROJECT_DIR}/.claude/hooks/block-rm.ps1"],
  "onFailure": "block"
}
```

His setup uses the matcher `Bash|PowerShell` with two handlers, so the one with `"if": "PowerShell(Remove-Item *)"` needs the same setting.